**Worked example: one FastMCP tool, part by part**

Anthropic's mcp-builder skill includes a Python guide with an example tool written in FastMCP, the official MCP Python SDK's high-level framework for MCP (Model Context Protocol) servers. FastMCP registers tools with the `@mcp.tool` decorator, validates input through Pydantic models, and generates the description and inputSchema from function signatures and docstrings.

The input model comes first:

```python
class ServiceToolInput(BaseModel):
    model_config = ConfigDict(
        str_strip_whitespace=True,
        validate_assignment=True,
        extra='forbid'
    )

    param1: str = Field(..., description="First parameter description (e.g., 'user123', 'project-abc')", min_length=1, max_length=100)
    param2: Optional[int] = Field(default=None, description="Optional integer parameter with constraints", ge=0, le=1000)
    tags: Optional[List[str]] = Field(default_factory=list, description="List of tags to apply", max_items=10)
```

The three configuration options strip whitespace from strings automatically, validate on assignment and forbid extra fields. Every parameter carries a `description` and constraints: lengths for the string, `ge`/`le` for the integer, `max_items` for the list. `param1` has no default, so it uses `Field(...)`, while the Optional parameters use `default=None` and `default_factory=list`.

The decorator follows:

```python
@mcp.tool(
    name="service_tool_name",
    annotations={
        "title": "Human-Readable Tool Title",
        "readOnlyHint": True,
        "destructiveHint": False,
        "idempotentHint": True,
        "openWorldHint": False
    }
)
async def service_tool_name(params: ServiceToolInput) -> str:
```

Besides the human-readable "title", these values say that the tool does not modify the environment, performs no destructive operations, has no additional effect when called repeatedly, and does not interact with external entities.

Last is the docstring, which automatically becomes the tool's 'description' field. In the example it explains the operation, lists each validated parameter with its type under Args, and states under Returns that the result is a JSON-formatted string.